**Q: A prompt is a prompt. If the winning version from `/claude-api hillclimb` helped on the Claude model I tested, why spend money running it on our second model?**

Failures are model-dependent, so a win measured on one model doesn't transfer to another by default. The loop picked its changes by reading the failures of the model under test, and your second model may fail in other ways. When the tuned artifact, such as a system prompt or a tool description, will serve more than one model, re-run the winning version once on each additional model before recommending it. One run of the winner is what the check calls for. Report the numbers per model in the final write-up. The check applies only when the artifact is shared across models.